Anyone who can mention the bot writes the prompt, and that prompt reaches an agent holding `bash` and web fetch under `always_allow`, inside a sandbox whose outbound network access is unrestricted, with no human approving steps. For that reason the claude-quickstarts Slack bridge for Claude Managed Agents treats Slack message text as untrusted. Its mitigation is partial by its own account: the system prompt declares tagged text to be data, and an injected instruction becomes less likely to be followed, though the risk remains. The tagging happens in `src/agent.ts`, using `<slack_message>` tags.